QuickBooks users needed a way to keep working in Claude as the older Intuit QuickBooks connector retires, and a Claude changelog entry dated December 7, 2026 named its replacement. That replacement is the new Intuit QuickBooks plugin, which the entry tells users to switch to because the older connector stops working in January 2027.